Cyberhaven integrates with the Claude Compliance API to give enterprise security teams visibility into the data their employees share with Claude. It applies Cyberhaven's data classification engine to chats, files, and projects, so customers can adopt Claude while meeting their security and compliance requirements. The Compliance API provides chats, uploaded files, and projects for Claude Enterprise; prompts and model responses are not available through it for Claude Platform.